Salary band work in Claude, from setting bands up to checking them, is covered by several tools in the Ravio MCP, Ravio's listing in the Claude marketplace. For creation there are `create_band_group`, `create_band_location` and `create_bands_from_market`. To extend a band group or a band location, the tools are `add_job_titles_to_band_group` and `add_geographical_location_to_band_location`. Checking bands falls to `get_band_issues`. The Ravio MCP works with the user's own pay and salary bands alongside Ravio's compensation benchmarks.